**Is there a short list of errors that shut scripts down outright? I'm building a lookup table for our event handler.**

Three cases are named for Claude Managed Agents (beta) sessions with async tools, as examples, so leave your table open to others:

- A `session.error` event that ends the turn because of a safety check by Anthropic
- An `exhausted` error because the thread isn't allowed to run or to use its model
- On a subagent's thread only, an `exhausted` error because the Messages API can't accept an image, a document, a URL, or a file

"Exhausted" means a `session.error` whose `retry_status` has the type `exhausted`. None of these is a stop, after which scripts mostly stay open. The server ends the thread's scripts and closes their calls.